**I assumed any organization with an Anthropic API key could use the RBAC Groups endpoints. Is that right?**

No. Access to the RBAC Groups API is limited to Claude Enterprise organizations. Holding an API key is not the deciding factor; what matters is whether the organization is a Claude Enterprise one. The restriction covers the RBAC Groups API as a whole, so it applies to calls such as List RBAC Group Members (`GET /v1/organizations/rbac_groups/{rbac_group_id}/members`), which returns the members of a given group. Before you build tooling around these endpoints, confirm that the organization you are working with is on Claude Enterprise.